"If you don't have a position, you'll get the vendor's default." That warning concerns AI/ML training rights in SaaS contracts, a clause on which, by the same account, each vendor already has a default and which is currently moving faster than any other. The claim comes from the cold-start-interview skill, the onboarding interview that records a team's playbook for the commercial-legal plugin in Anthropic's claude-for-legal GitHub repository.